A freight broker's platform team issues workload identities through a SPIRE OIDC discovery provider. Before its quote-drafting service on the Claude API goes live, a reviewer asks in what order signing keys should be added and retired.

For Workload Identity Federation (WIF), where Anthropic caches the issuer's public key set (JWKS) in `discovery` and `explicit_url` modes, the safe order is:

1. Add the new key to the JWKS.
2. Wait at least 15 minutes before signing tokens with it.
3. Leave the replaced key published until the tokens it signed have expired.

Managed identity providers typically follow this on their own. Teams that operate their own issuer should confirm that their rotation policy publishes keys ahead of first use. Besides SPIRE, that includes a self-managed Kubernetes cluster and an Okta custom authorization server with a configured rotation schedule.